# The MCP roadmap

The MCP roadmap is where Core Maintainers publish priorities for the Model Context Protocol during release planning. It covers the next six to twelve months and also lists dependencies across working groups and SDKs. Proposals that align with the roadmap receive review priority. A place on the roadmap, however, guarantees neither acceptance of a proposal nor its inclusion in any particular specification release.